A worker that calls `client.messages.create(...)` on the Claude API may want separate log lines for separate failures. With the latest Python SDK it can sort them four ways, and it sees an error only once any SDK retries have failed. A reached monthly spend cap, which is one error code, maps to `anthropic.EnforcedSpendLimitReachedError`. Any other 429, which is one HTTP status, maps to `anthropic.RateLimitError`. A timeout or network failure with no response maps to `anthropic.APIConnectionError`. Every error response still unhandled maps to `anthropic.APIStatusError`.